**For the stalled-MVP diagnostic in Anthropic's Founder's Playbook, Claude just needs my retention numbers, right?**

No, retention data is only one of three inputs. In "The Founder's Playbook: Building an AI-Native Startup," Anthropic tells founders to feed Claude their retention data, their user feedback, and their original problem hypothesis. The exercise appears in the MVP stage chapter and is meant for a founder who has gone through three or more iteration cycles with no meaningful movement toward their product-market fit benchmarks. Once Claude has all three inputs, the founder asks it a set of diagnostic questions, one of which is whether the gap between designed value and experienced value is a positioning problem or a product problem.